**Q: I'm new to this, so sorry if it's basic! Beyond meetings and documents, does Tana's Claude integration have anything for organizing a workspace, sharing things, or setting up agents?**

It does. The tool list on Tana's page in the Claude marketplace includes three further groups, sorted here by name. For types, spaces and sharing, there are `getTypes`, `manageTypes`, `manageSpace`, `manageAccess` and `getShareLink`. Proposals are covered by two tools, `listProposals` and `approveProposals`. For creating agents and skills, the listing has `createAgent` and `createSkill`. These nine appear alongside the meeting and document tools, such as `readFullTranscript` and `moveDocuments`, on the same listing, which presents Tana as "Your meetings, decisions, and docs as Claude context."